Explicit invocation in the Claude Agent SDK means asking for one particular subagent by mentioning its name in the prompt. A subagent is a separate agent instance that the main agent spawns for a focused subtask. With an agent defined as `code-reviewer`, this prompt requests it directly:

```text
"Use the code-reviewer agent to check the authentication module"
```

The alternative is automatic invocation, in which Claude picks a subagent from the task and each agent's `description`.